Before each release, a graduate student who maintains her lab's simulation software runs three shell scripts by hand and then reads through their output. She would like a single Claude Code command that runs all three and summarizes what happened.

The multi-script workflow pattern fits. The command-development reference in Anthropic's plugin-dev plugin recommends it for complex plugin workflows with multiple steps: the command orchestrates several plugin scripts and then asks for the outputs to be reviewed. `allowed-tools: Bash(*)` permits bash, and `${CLAUDE_PLUGIN_ROOT}` points to the plugin directory holding the scripts:

```markdown
---
description: Complete build and test workflow
allowed-tools: Bash(*)
---

Build: !`bash ${CLAUDE_PLUGIN_ROOT}/scripts/build.sh`
Validate: !`bash ${CLAUDE_PLUGIN_ROOT}/scripts/validate.sh`
Test: !`bash ${CLAUDE_PLUGIN_ROOT}/scripts/test.sh`

Review all outputs and report:
1. Build status
2. Validation results
3. Test results
4. Recommended next steps
```